"Eval", in the context of the `claude-api` skill's `/claude-api build-eval` workflow, names a combination of three components for testing a Claude-powered application:

1. A set of input examples.
2. A way to run the app against each input.
3. A way to grade each output.

The second component, known as the runner, is often a plain Python script. The first and third components, the inputs and the grading method, are the two that the user must explicitly approve.